**Q: I've written a few Claude Code slash commands for myself. If I publish them through a plugin marketplace, is it really any different from keeping them local?**

Yes, it is different. The command-development skill in the plugin-dev plugin (GitHub repository anthropics/claude-plugins-official) has a reference file, `marketplace-considerations.md`, devoted to slash commands designed for distribution. It says that commands distributed through marketplaces "need additional consideration beyond personal use commands," and it gives three reasons. A distributed command must work across environments, it must handle diverse use cases, and it must provide an excellent experience to users the author doesn't know. The guidelines that follow from this cover topics such as platform detection, dependency checks, graceful degradation, first-run onboarding and error handling.